# TypeScript SDK and FastMCP 3.x compared

The `build-mcp-server` skill, in the mcp-server-dev plugin of anthropics/claude-plugins-official, recommends two frameworks for a remote streamable-HTTP MCP (Model Context Protocol) server. Its `remote-http-scaffold.md` file holds a minimal working server for each and says to begin there and add tools afterward.

| | TypeScript SDK | FastMCP 3.x |
|---|---|---|
| Language | TypeScript | Python |
| Install | `npm init -y`, then `npm install @modelcontextprotocol/sdk zod express` and `npm install -D typescript @types/express @types/node tsx` | `pip install fastmcp` |
| File | `src/server.ts` | `server.py` |
| Input schema | Written as zod fields | Derived from type hints |
| Description | The `description` field | The docstring |

In TypeScript, `server.registerTool` receives a name, a configuration object and an async handler that returns a `content` array. Here `server` is an `McpServer`, `z` comes from zod, and `upstreamApi` stands for the wrapped service:

```typescript
server.registerTool(
  "get_item",
  {
    description: "Fetch a single item by its ID.",
    inputSchema: { id: z.string() },
    annotations: { readOnlyHint: true },
  },
  async ({ id }) => {
    const item = await upstreamApi.get(id);
    return { content: [{ type: "text", text: JSON.stringify(item) }] };
  },
);
```

The Python version of the same read-only tool is a decorated function:

```python
from fastmcp import FastMCP

mcp = FastMCP(
    name="my-service",
    instructions="Prefer search_items before calling get_item directly — IDs aren't guessable.",
)

@mcp.tool(annotations={"readOnlyHint": True})
def get_item(id: str) -> dict:
    """Fetch a single item by its ID."""
    return upstream_api.get(id)

if __name__ == "__main__":
    mcp.run(transport="http", host="0.0.0.0", port=3000)
```

Because a FastMCP docstring reaches Claude's context window word for word, the skill asks for docstrings that are terse and action-oriented.